If `make check` or `make sign` fails after you edit `policy/` in the openshell-policy quickstart (anthropics/claude-quickstarts), a leftover demo copy may be the cause. Both targets announce when they read the copy and fail once `policy/` differs from what was copied. To see which policy directory and ledger are in use, run `agentpolicy status`. The copy exists so that the demo leaves the tracked tree unchanged, and all `make` targets prefer it for as long as it is there. It is `state/demo/`, written by `make keys`, and it has to be deleted before work on your own profiles begins.